**I have a key set file from our agents team and no idea where it goes in Keycloak**

*Every identity provider I've added before used a JWKS URL. This time I was handed a file and an issuer URL for our self-hosted Claude Managed Agents deployment.*

Those are the two inputs you need. In the realm, add the deployment as an identity provider of the type **JWT Authorization Grant**, and enter the deployment's issuer URL. Turn **Use JWKS URL** off, then paste the key set into **Validating public key**.

The same key set is also imported on the **Keys** tab of the deployment's client. When the deployment gets a new key set, replace it in both places at once and click **Save** on that client's **Settings** tab, or a removed key can keep working.